For a year, Aisha has copied a file to `/etc/claude-code/managed-settings.json` on every Linux workstation in her robotics lab. The lab now has a Claude apps gateway, and she wonders whether she must learn a new format to deliver the same rules centrally.

She does not. In `gateway.yaml`, each `code` or `cli` value of a managed policy is a complete Claude Code `managed-settings.json` document, with the schema used for MDM or that file path, only written as YAML. Aisha can translate her keys directly.

The Claude Code CLI applies the delivered document at the managed tier. It ranks above user and project settings and takes the place of server-managed settings. One limit follows: settings restricted to OS-level policy sources, such as `policyHelper` and `wslInheritsWindowsSettings`, are ignored when they arrive this way, so placing them in the gateway policy does nothing.